Three things puzzle the developer of a sports league fixture generator on Claude Opus 4.6 (`claude-opus-4-6`). She gave the model a token allowance for reasoning and wonders whether it is a hard ceiling, why the returned reasoning looks so short, and how large the number may be.

Her request uses manual extended thinking, the Claude API's legacy mechanism: `thinking: {"type": "enabled", "budget_tokens": N}`. First, `budget_tokens` is a target for thinking tokens, and it isn't a strict cap. Second, the budget applies to the full thinking, while Claude Opus 4.6 returns a summary by default. Third, `budget_tokens` must be less than `max_tokens`, leaving room for the response, unless interleaved thinking is used.

```python
import anthropic

response = anthropic.Anthropic().messages.create(
    model="claude-opus-4-6",
    max_tokens=16000,
    thinking={"type": "enabled", "budget_tokens": 10000},
    messages=[{"role": "user", "content": "Schedule 12 teams across 3 fields."}],
)
```

On Claude 4.7 and later models, this Python SDK request returns a 400 error.